"No internet, so nothing can get out," a developer writes in the launch notes for an agent that summarizes user-submitted forum threads. She has confirmed that `curl` to a website fails inside the sandbox and considers the job finished.

The note overstates what `egress.mode: closed` does in self-hosted Claude Managed Agents on Kubernetes. In that mode a sandbox pod reaches only your servers and the dispatcher, yet data can still leave it. As one example, code that brings its own key or token for your server can store data on that server.

Three tasks come before agents do real work:

- Check that pings are blocked, since some network plugins let them bypass network policies.
- Keep sandboxes off cluster DNS, because lookups can carry data out.
- Review the mode's other limits in the documentation that comes in your release's archive.